An `mcp_toolset` object is what a Messages API request gains when it migrates off the deprecated `mcp-client-2025-04-04` version of the beta MCP connector, Claude's link to remote Model Context Protocol servers. Delete `tool_configuration` from the server entry so that `type`, `url`, `name` and `authorization_token` remain. Then add the toolset to `tools`, with `mcp_server_name` repeating the server's `name`:

```json
"mcp_servers": [
  {
    "type": "url",
    "url": "https://mcp.example.com/sse",
    "name": "example-mcp",
    "authorization_token": "YOUR_TOKEN"
  }
],
"tools": [
  {"type": "mcp_toolset", "mcp_server_name": "example-mcp"}
]
```